**How many domains a Managed Agents web tool list can hold**

Sixty-four domains is the maximum for one list, and one domain is the minimum. Every item needs at least 1 character and at most 255. Repeats are rejected, so a list naming `example.com` twice is invalid, whereas `example.com` beside `www.example.com` passes the duplicate rule as two distinct domains. These limits govern both `allowed_domains` and `blocked_domains` on the `web_search` and `web_fetch` toolset entries of Claude Managed Agents, used with the `managed-agents-2026-04-01` beta header.